**I was planning to toggle the advisor's caching from turn to turn and remove the advisor once the hard part is done. Good design?**

I'd avoid it. For the Claude API's advisor tool (beta `advisor-tool-2026-03-01`), the recommended practice is to set `caching` once and to change or remove the advisor only in new conversations.

The reason is that removing the tool, or altering its `model` or `caching`, edits `tools` and invalidates the thinking blocks already in the history. On Claude Opus 5.6, Claude Sonnet 5.6, Claude Fable 5.2 and Claude Mythos 5.2, every account gets a 400 for that unless `thinking.block_binding.prefix_mismatch_behavior` is `"drop_block"` (beta `thinking-binding-controls-2026-08-01`) from then on. Choose the advisor settings when the conversation begins, and apply a different configuration when the next one starts.